**Billing glossary for individual Claude subscribers**

**Subscription charge.** What you pay for Claude Pro, Max, or Ultra. It covers the plan's included usage, up to the plan's limits.

**Usage credits.** A separately purchased balance that lets a subscriber on one of those three plans keep working after reaching an included limit, where they would otherwise be blocked. Consumption is priced at standard API rates on a pay-as-you-go basis. Expect to find these amounts on the bill as additional charges, apart from the subscription.

**Monthly API credits.** An allotment included with Max and Ultra plans. Despite the similar name, it is kept separate from usage credits and cannot stand in for them in Claude, Claude Code, or Claude Cowork.

**Non-refundable purchase.** The default status of any usage credit purchase. Canceling the subscription doesn't bring the money back, and neither does deleting the account.

**Refund on account transition.** Usage credits bought directly from Anthropic are refunded in four situations:
- the user upgrades to Team in place;
- the user moves a personal account to an organization, for example with Bring what you can;
- the user closes the personal account with Start fresh;
- the account closes at a domain claim deadline.

**Used credits.** The portion of a purchase already consumed. It is never refunded, so a subscriber who has spent part of a directly purchased balance and then upgrades to Team in place doesn't recover the spent part.

**Legal and fraud exceptions.** Refund exceptions also apply where local law requires them, or in cases of fraud.